A crossword-generation project compiles on one maintainer's laptop and fails with `unknown field` on another's. Both use Go SDK v2 with Claude Managed Agents (beta), but in different v2 versions.

The latest Go SDK version drops a stray `s` from six beta union field names, and older v2 versions keep it. On `undefined` or `unknown field` for one of them, try the other spelling. Five are Managed Agents names (older, then latest):

- `OfBetaManagedAgentsAgents`, `OfBetaManagedAgentsAgent`
- `OfBetaManagedAgentsAdvisors`, `OfBetaManagedAgentsAdvisor`
- `OfBetaManagedAgentsMultiagentSelfs`, `OfBetaManagedAgentsMultiagentSelf`
- `OfBetaManagedAgentsAgentWithOverridess`, `OfBetaManagedAgentsAgentWithOverrides`
- `OfBetaManagedAgentsModelConfigsEffortBetaManagedAgentsEffortLevel`, `OfBetaManagedAgentsModelConfigEffortBetaManagedAgentsEffortLevel`

The constructors named after the first two lose the `s` as well, and the other three have no constructor in v2. In the last pair, the letter sits in the middle (`Configs`). The sixth name is `OfContainers`, which becomes `OfContainer` in the beta unions.